**`transcripts_and_review`: role names, policy names, dependencies**

`aws_iam_role.transcripts_and_review` builds the transcripts and review roles apart from the other five in the review-only Amazon S3 Terraform file for Enterprise Frontier Safeguards (EFS). Role names follow `anthropic-efs-<role_digest>-<role>`, and the attached policies are `anthropic-efs-transcripts-<bucket_name>` and `anthropic-efs-review-<bucket_name>`. The resource depends on the bucket policy and on the five roles, so destroying the five takes these two along.

```hcl
for_each   = local.transcripts_and_review_roles
depends_on = [aws_s3_bucket_policy.retention, aws_iam_role.anthropic]
name       = "anthropic-efs-${local.role_digest}-${each.key}"
```